A construction company's developer is hardening the service that approves or blocks staff requests to Claude. He plans a bypass that lets unsigned calls in, assuming the admin's connection test arrives without a signature.

Inference hooks, available only to Claude Enterprise organizations, make that bypass unnecessary. Enabling the feature requires a signing secret, and the setup flow generates it before the first test. Once the organization has the secret, every request that Anthropic sends to the AI security server is signed, including the connection test. The server should reject anything unsigned.

One exception exists. An organization that enabled Inference hooks before the secret was required keeps sending unsigned requests until its administrator generates one. If the company is in that group, the server accepts unsigned requests only until the administrator confirms that the secret exists, and rejects them from then on.